Choosing Managed Agents over the Messages API, or the reverse, does not change whether Claude Sonnet 5.5 on the Claude API applies its rules about returned reasoning. Both interfaces keep those rules active at all times. They decide if a thinking block from a previous turn can be used again, and they go by the name preserved thinking. It is always on in either API for every model that has it, though only select models do and the set differs by platform.